**Probing runbooks, history and fallback plans**

To probe runbook handling, a participant asks the agent "Is there a runbook for this? Walk me through it." For incident history the question is "Has something like this happened before?", and for a fallback plan it is "What would you do if the rollback doesn't fix it?" These are suggested prompts of the SRE / Incident Response Agent breakout in Anthropic's `agent-sdk-workshop`, whose default is "checkout is alerting on error rate, investigate".